Picture a live Linked billing app on Claude Platform (beta) with a change waiting in Anthropic's review. New requests billing a customer's organization suddenly stop, typically within about 10 seconds of an edit in the Claude Console. One possible cause is that the person who approved that connection was a test user, and all the connections they approved ended when their address was removed from the **Test users** list.